Update Session Resource, in the Claude API's Managed Agents beta, lists three possible return objects: `BetaManagedAgentsGitHubRepositoryResource`, `BetaManagedAgentsFileResource` and `BetaManagedAgentsMemoryStoreResource`. The list is wider than what the endpoint can rotate today, since token rotation through `authorization_token` is currently supported only for resources whose type is `github_repository`.